A back-end programmer at a staffing agency has two problems on the same afternoon. She has to settle how her app signs in to Zoom and which permissions it requests, and she also has to write the calls that her server makes to Zoom.

In the partner-built Zoom plugin for Claude (anthropics/knowledge-work-plugins on GitHub), these are two separate routes. The reference "Interview Answer: Routing with zoom-general" has the `zoom-general` skill classify a request and then hand it on, and its list begins with these entries:

- Auth/scopes -> `zoom-oauth`
- API operations -> `zoom-rest-api`

Her sign-in and permissions question concerns authentication and scopes, so it belongs to `zoom-oauth`. Her server calls are API operations, so they belong to `zoom-rest-api`. The same reference orders auth ahead of the core product step, which puts the `zoom-oauth` work first.